**Building a chat front end for a Claude Fable 5.2 agent. Would a "Continue" button that sends the word "continue" do for approvals?**

Send something more specific. When you ask Claude Fable 5.2 to keep going or approve a step, the message should say exactly what you want done. A bare "continue", a "go" or a thumbs-up doesn't name the action being approved. If the agent has proposed a database migration, a good reply names both the action and its target:

```text
Yes, run the migration on the staging database
```

For your interface, that could mean filling the button's message with the action under discussion, or prompting users to type a full sentence. The same advice applies when you reply by hand.